Some students paste one paragraph into a thesis-feedback tool and others paste two hundred pages. The developer learns how large a submission was only after the paid call has finished, and wants to know beforehand.

The Claude API offers token counting for this. In the Python SDK, `client.messages.count_tokens(...)` accepts the `model`, `messages` and `system` of the request being planned. The returned object has an `input_tokens` field with the size of the input.

```python
count_response = client.messages.count_tokens(
    model="claude-opus-5-6",
    messages=messages,
    system=system
)
print(count_response.input_tokens)
```

With that number the tool can warn the student, ask for a shorter excerpt or go ahead with `client.messages.create(...)`. Multiplying it by the model's input price, $4.00 per 1M tokens for `claude-opus-5-6`, gives an input cost. The count covers input only and says nothing about the reply.